For two weeks, a small real estate listings company has been rewording the prompt that asks Claude to write property descriptions. Every Friday the founders read three outputs, argue about which sounds nicer, and change a sentence. Nobody can say whether the descriptions are improving.

The team has begun prompt engineering, the work of refining a prompt, without the groundwork. Anthropic's guidance for Claude says that a developer who is missing clear success criteria, empirical tests against those criteria, or a first draft prompt should first spend time putting them in place. This team has a draft but has neither criteria nor tests.

Anthropic's guide "Define success criteria and build evaluations" offers tips and guidance for this stage. The founders should pause the rewording, write down what a successful description contains, set up a test against that definition, and only then return to the prompt.